**Q: Our incident bot needs its MCP webhook subscription to run more or less permanently. Should I just set `ttlMs` to a year's worth of milliseconds?**

Ask for no expiry directly. SEP-3415, the MCP Events Extension proposal created 2026-10-05, advises that a webhook subscription needing to outlive about a day is better modelled as an explicit no-expiry request than as a very long finite TTL (time to live). Send `"ttlMs": null` in the `events/subscribe` params. A server that grants it takes on defined obligations, such as persisting the subscription across restarts.

Not every server will agree. One that expects only short-lived subscribers, such as a coding agent following a single CI run, can reasonably cap grants at minutes to an hour. Check the returned `refreshBefore`, and refresh before it whenever it is finite.